**Q: Two things I can't find names for: changes to the rule limiting connectors to verified domains, and changes to the Compliance API's own configuration. Are either logged?**

Both are, in the Claude Compliance API activity feed. `org_connector_domain_guard_updated` records an Enterprise admin changing whether connectors are restricted to verified domains. It is a single "updated" type rather than an enabled and disabled pair. `org_compliance_api_settings_updated` records that the organization's Compliance API settings were updated.

One request can fetch the two together:

```
GET /v1/compliance/activities?activity_types[]=org_connector_domain_guard_updated&activity_types[]=org_compliance_api_settings_updated
```